A startup sells an email drafting tool and works out its margins from the size of each prompt. Its developer measures prompts with the Claude API's `messages/count_tokens` endpoint and wonders whether every token in the result will be charged, including any the team did not write.

The count and the bill can cover different things. Token counts on Claude Platform might include tokens that Anthropic adds automatically for system optimizations. Those system-added tokens are not billed; billing reflects only the developer's own content. For the margin spreadsheet, the `input_tokens` figure is therefore a planning number that may contain some unbilled tokens, and it is also an estimate that can differ slightly from the actual input when the message is created. The startup has no reason to pass a charge for system-added tokens on to its customers.